**Which Zoom product uses the `video_mgmt:` scope prefix**

A Zoom OAuth scope that starts with `video_mgmt:` and comes as a pair, once plain and once ending in `:admin`, belongs to Zoom Video Management. An example pair is `video_mgmt:write:playlist` and `video_mgmt:write:playlist:admin`; no `:master` form is given for any of these scopes. They cover API endpoints for channels, permissions, playlists, videos and files, the five groups under which the partner-built Zoom plugin in anthropics/knowledge-work-plugins lists them, in the granular scopes reference of its oauth skill.